**Q: I call `interrupt()` while a tool is running and expect my `PostToolUseFailure` hook to fire with `is_interrupt` set to True. Nothing happens. Is this a bug in the Python Agent SDK?**

It's the defined behavior. In `claude-agent-sdk`, cancelling a running tool with `interrupt()` does not fire the `PostToolUseFailure` hook at all. The interruption message appears in the tool result instead, so look there.

The `is_interrupt` field means something narrower than its name might suggest. It is an optional `bool` on `PostToolUseFailureHookInput`, the input for that hook, and it is True when the failure reached Claude Code as an abort rather than as an error the tool itself reported. Since the key can be absent, read it with a default:

```python
def was_abort(hook_input):
    return hook_input.get("is_interrupt", False)
```